After Claude saves a generated image to its output directory with the code execution tool, the application needs that file's ID before it can download anything. The ID is nested in the Messages API response. Walk `response.content`, keep the `bash_code_execution_tool_result` items whose `content.type` equals `bash_code_execution_result`, and take `file_id` from every block in `item.content.content`. This Python helper returns the list:

```python
def extract_file_ids(response):
    file_ids = []
    for item in response.content:
        if item.type == "bash_code_execution_tool_result":
            content_item = item.content
            if content_item.type == "bash_code_execution_result":
                for output_block in content_item.content:
                    file_ids.append(output_block.file_id)
    return file_ids
```